**Choosing how to adjust Claude Code's behavior**

When you want Claude Code to behave differently, first decide whether the change should last. A value you only want to try belongs on the command line at startup, where it applies to that single session. A lasting change has two routes: open the settings file for the scope you want in an editor and write the key yourself, or pick the option in the terminal's `/config` menu if it is one of the few listed there. Command line, settings file and `/config` menu are the three ways Claude Code offers to change a setting.